Anthropic's implementation of Chartography, Surge AI's 2026 chart-reading benchmark, ran on Claude Managed Agents in the standard cloud sandbox and covered the complete released set of 100 questions. Configurations that paired the working model with a second model for consultation used the Managed Agents advisor. Claude Opus 5 was measured alone on August 6 and 9, 2026, and Claude Opus 5.5 was measured on September 20, 2026.